**Briefing: reading the run directory of a math-proof `siege` run**

The `siege` skill in the math-proof Claude Code plugin keeps its work in a run directory, written DIR. These are the files that its judge sub-agent uses when drafting and refining the proof.

- `DIR/problem.md`, `DIR/notes.md`, `DIR/summary.md` and `DIR/ledger.md` hold the problem, the judge's running notes, the running summary and the claims ledger. The draft step reads these first, together with the final round's results.
- `DIR/round{R}_q*.answer.md` files are workers' results for round R. `DIR/index.md` lists their status, and the final round's results are the newest files marked answered and not DEGENERATE.
- `DIR/…_q{k}.partial.md` stands in for a query that the index marks "partial". An engine (a worker) was cut off, and the file preserves its unfinished, unverified notes. The draft and refine briefs both treat such notes as leads rather than results.
- `DIR/extra_q{k}.md` files are targeted queries written by the judge, with answers in `DIR/extra_q*.answer.md`. The answering engine receives nothing except the query file followed by the problem statement, so each query carries inline whatever it builds on and leaves the problem text out.
- `DIR/judge/{S}_previous_proof.md` is the copy of the incoming draft that a refine step named {S} saves before it rewrites `DIR/proof.md` in full. The same step rewrites `DIR/notes.md` and answers in under 150 words.

Finished answer files end with a marker line:

```
=== END OF ANSWER … ===
```

The briefs describe that line as bookkeeping, with no mathematical content.